Code that matches `credential-exposure` in a plugin's `content_scan.reason` field can start receiving `credential_exposure` after an SDK or `ant` CLI upgrade. The Claude Enterprise Plugins API returns hyphenated reason values to requests that send a certain beta header, and underscored values otherwise. Certain SDK and CLI releases add it on their own, so moving to one that omits it switches the format. The header responsible is `anthropic-beta: ce-plugins-2026-09-01`.